A Claude Code user who can install a mod from any marketplace, point `--plugin-dir` at any directory, and load a mod Claude wrote mid-session is working in an organization with no plugin controls. A mod is a plugin whose code runs inside Claude Code. Two more paths exist there, and they survive the addition of a marketplace allowlist or `disableSideloadFlags`: plugins synced from claude.ai, and skills-directory plugins. The second of these closes when the marketplace allowlist omits `skills-dir`.